No separate API keys are needed to give Claude access to Bloomreach Marketing and Search accounts. The user signs in via Bloomreach SSO, meaning single sign-on, instead. This is how authentication works for Loomi Connect, a plugin in the Claude marketplace. Holding a Bloomreach account is only part of the requirement, because Loomi Connect must also be enabled on that account.